**Rotating an inference credential with a Claude Desktop bootstrap server**

Credential rotation through a bootstrap server has one governing rule: the previous inference credential must stay valid until the whole fleet has relaunched. A bootstrap server is the HTTPS endpoint an organization hosts to return each user's Claude Desktop configuration as JSON, and inference credentials are among the settings that take effect only after the app restarts. Devices that are powered off are part of that fleet. For them, keep the previous credential valid until their next launch.